Nothing runs until a person presses Enter, even though a **put in prompt** button can fill the prompt box with the suggested command. One command is suggested at a time, together with why it is the one to run. A workspace that no one has started is pointed to `/code-modernization:modernize <name>`, which asks about the user's goal and supplies the first step, and an unsigned brief brings up a **sign the brief** button. All of this sits under Next in the live progress pane of Claude Code's code-modernization plugin.